A developer at a property management firm creates dreams from Java, each taking a memory store as input. For experiments she wants the result written to a fresh store, and for routine runs she wants the store she supplied to be updated directly.

Dream creation has a setting for that choice. Version 2.54.0 (2026-08-13) of the Anthropic Java SDK added `output_behavior` to dream creation. It selects one of two outcomes: create a new memory store, or update the input store in place.

She upgrades to 2.54.0 or later and sets `output_behavior` each time she creates a dream. Her experiments take the option that creates a new memory store. Her routine runs take the option that updates in place, which changes the input store itself.